A business school student is writing about companies that appeared when offices emptied and teams moved to video calls. She wants one example that shows what such a company first sold and what later pushed it to change its technology.

tl;dv fits the assignment. According to the Claude case study about it, tl;dv emerged in the wake of the 2020 remote work boom, answering a growing need for efficient virtual meeting management. Its initial product did three things for video meetings: automated recording, transcription and summarization. The company soon saw that AI could transform the platform, but it faced challenges in delivering insights to users that were fast, accurate and actionable. Those difficulties were the point at which tl;dv turned to Claude to power its next generation of meeting intelligence.